Port 3000 on 127.0.0.1 is where Anthropic's mcp-builder example server for MCP (Model Context Protocol) TypeScript SDK v2 listens in HTTP mode, unless the `PORT` environment variable gives another port. Requests to `/mcp` are routed by one line:

```typescript
app.all("/mcp", (req, res) => void nodeHandler(req, res, req.body));
```

Outside HTTP mode the program calls `serveStdio(createServer)` with its server factory and writes its startup message through `console.error`. In the route above, `app` comes from `createMcpExpressApp()`, which supplies `express.json()` and Host/Origin checks for localhost, and `nodeHandler` is `toNodeHandler(handler)` applied to the result of `createMcpHandler(createServer)`.